**I've heard CellxGene datasets sometimes come with ready-made models, though not always. Is that so?**

Yes. According to the scArches guide in the scvi-tools skill of Anthropic's bio-research plugin, many CellxGene datasets (https://cellxgene.cziscience.com/) provide pre-trained models. It says "many" rather than all, and advises checking each dataset's documentation for model availability.

The guide's example workflow has three steps. First, download the reference dataset and its model. Second, load the model:

```python
model = scvi.model.SCANVI.load("cellxgene_model/")
```

Third, map your own data, the query, onto that reference with the guide's scArches steps, which use `prepare_query_anndata`, `load_query_data` and fine-tuning. scArches maps query data to a pre-trained reference without retraining from scratch.